A customer can lower an app's monthly spend cap, or unlink the app altogether, without opening the developer's product. Those changes are made at https://platform.claude.com/keys/linked-platforms, the Linked platforms page, and the original approval also happens on an Anthropic page. Engineering teams should design for activity that their app can't see. This arrangement is part of Linked billing, the beta feature of the Claude API that bills an app's usage to the customer's Claude organization.